**Sonnet as advisor to Opus 4.8: which versions?**

*Executor `claude-opus-4-8`, advisor `claude-sonnet-5`, 400. Are all Sonnets out?*

Only some are. For the Claude API advisor tool (beta), a `claude-opus-4-7` or `claude-opus-4-8` executor (the request's `model`) accepts `claude-sonnet-5-6` and `claude-sonnet-5-5` as advisor (the tool's `model`). It does not accept `claude-sonnet-5` or `claude-sonnet-4-6`, and `claude-opus-4-6` and `claude-haiku-5-5` are invalid as well. Each invalid pair returns `400 invalid_request_error`.

```json
{"type": "advisor_20260301", "name": "advisor", "model": "claude-sonnet-5-5"}
```

The remaining valid advisors are `claude-mythos-5-2`, `claude-fable-5-2`, `claude-mythos-5-1`, `claude-fable-5-1`, `claude-mythos-5`, `claude-fable-5`, `claude-opus-5-6`, `claude-opus-5-5`, `claude-opus-5`, `claude-opus-4-8` and `claude-opus-4-7`. Note that `claude-opus-5-6` returns a 400 if the organization doesn't meet its data retention requirement, in which case `claude-opus-5-5` is the substitute.